What Claude can see in Scribe is limited to the teams, documents and workflows visible to the person who connected it. That boundary comes from the user's existing Scribe permissions, which the connection honors after the user authenticates through OAuth. This is how access works in Scribe MCP, listed in the Claude marketplace.